When flashing an M5Stack board on Linux stops with `Permission denied` or `Could not open port` even though `detect.py` located the port, that pattern points to permissions rather than a hardware fault. Most distros let a non-sudo user reach `/dev/ttyACM*` and `/dev/ttyUSB*` only through group membership. The groups are named as `uucp` for Fedora and `dialout` for Debian, Ubuntu and Arch by m5-onboard, the cwc-makers plugin skill that provisions these devices and whose `detect.py` script discovers ports.